At a web agency, Malik added a company-wide list of approved MCP servers in the admin console. The next morning, MCP tools that the laptops had pre-approved for developers were no longer covered by those approvals.

Three of a computer's Claude Code managed settings apply unless an administrator sets them in the Enterprise Admin Console: `statusLine`, `claudeMd`, and `allowedMcpServers`. This holds while the developer is signed in to the organization.

Setting `allowedMcpServers` in the console has a side effect. Whether Malik does it in the console's JSON or with **Allowed plugin MCP servers**, the computer's allow rules for MCP tools, resources, and skills also stop applying. That explains what his developers saw.

Versions differ: before Claude Code 2.1.337, the computer's `statusLine` stops applying at sign-in, and so does `allowedMcpServers` unless the computer also sets `allowManagedMcpServersOnly`.